**Q: We can't predict which websites our agents' shell commands will need. Which self-hosted Claude Managed Agents setting on Kubernetes covers that, and what's the catch?**

That case calls for `egress.mode: publicInternet` in `cma-values.yaml`. Each sandbox pod can then reach four things: your servers, the dispatcher, a DNS server, and the public internet.

The catch is that code running in the sandbox can send any data it can read out to the internet. Two conditions should therefore both hold: the commands really need the whole internet, and the agents handle neither sensitive data nor untrusted content. If either fails, choose `gateway` (only hosts you list) or `closed` (no network for commands). Make that choice before you install the sandboxes chart, since moving to either of those modes later stops existing sandboxes from working.